**Auto-approval or confirmation for tool calls**

Whether a Managed Agents agent's tool calls are approved automatically or wait for confirmation can be decided tool by tool when the agent is managed with the Anthropic Terraform provider. In the `anthropic_beta_agent` resource, tools such as `web_fetch`, `read`, `grep` and `glob` have their own entries in `tools.agent_toolset_20260401.configs`, and the optional attribute that makes this choice in each entry is `permission_policy`.

```terraform
tools = [{
  agent_toolset_20260401 = {
    configs = [
      { web_fetch = { permission_policy = { always_ask = {} } } }
    ]
  }
}]
```